**Can the API tell me whether an application was declined?**

*New to this:* One of our end customers applied to Anthropic for zero data retention (ZDR) from our enrollment link. Their user profile's `data_retention_exemption` status isn't `active`. Am I missing a field that says "pending" or "rejected, because…"?

*Answer:* You aren't missing one. The Claude API's user profile response gives no reason when the status isn't `active`. Start with the customer: ask whether their application is in review, was declined, or is still approved. Reviews can take several weeks, and Anthropic can withdraw an earlier approval, so each answer is plausible. That question comes before checking profile linking or your own setup. Meanwhile, keep the customer's requests in the workspace with 30-day retention.